**Keeping Claude Code transcripts for years**

Long retention of Claude Code session transcripts comes from choosing a big day count, such as `3650`. Writing zero in the hope of switching cleanup off does not work, because validation rejects it and the lowest accepted value is `1`. The setting in question is `cleanupPeriodDays`, which defaults to `30`, so the long-retention form in a settings file is `{"cleanupPeriodDays": 3650}`.